**My coworker talks as if AI will simply fix whatever we point it at. Does Anthropic's AI Fluency course back that up, or is it more cautious?**

It is more cautious. The Claude Academy course "AI Fluency: Framework and Foundations" closes with a reminder that AI systems are powerful but are not magical solutions. In its view, they are only as useful and as safe as people enable them to be through thoughtful engagement.

Both usefulness and safety therefore depend on the people involved. The course teaches four competencies for working with AI: Delegation (choosing what to do with AI), Description (communicating with it), Discernment (evaluating its outputs and behaviors), and Diligence (collaborating responsibly).